# Troubleshooting: no watermark detected in text that Claude wrote

**Symptom.** A fact-checking organization with access to Claude watermark detection, which is in private preview, tests a passage known to have come from Claude, and no mark is found.

**Background.** A supported Claude model weaves an imperceptible watermark directly into the text it generates. Readers cannot see it, and it leaves meaning, quality, and readability unchanged. Since it is part of the text, copying and pasting carries it along, so a plain paste is not the explanation. It may persist through some editing.

**Cause 1: non-default sampling parameters.** Claude Opus 4.6, Opus 4.5, Opus 3, Sonnet 4.6, Sonnet 4.5, and Haiku 4.5 all support text watermarking, but their output may not reliably carry it when `temperature`, `top_p`, or `top_k` has a non-default value. For Opus 4.6, Opus 4.5, Sonnet 4.6, Sonnet 4.5, and Haiku 4.5 the caveat holds on first-party surfaces and on cloud partners (AWS, Google Cloud, Microsoft Foundry). It concerns the text watermark; those five models also support Content Credentials (C2PA), the signed provenance metadata on files.

**Cause 2: Claude Opus 3 outside first-party surfaces.** Marking support for Opus 3 is limited to first-party surfaces.

**Cause 3: the text predates marking.** Content produced by a model before marking was supported for that model may carry no detectable mark.

**Cause 4: too little original text remains.** Heavy editing, paraphrasing, translation, or mixing into other writing can leave no detectable mark, and a very short passage may be too small for a reliable signal.

**What to record.** Report the result as "no mark detected." That outcome does not mean the content wasn't AI-generated or processed by Claude.